The finance lead at a small recruiting firm asks Ben how much text their job-description generator consumes per request. Ben has been estimating it by counting words in a spreadsheet.

The Claude API already returns the numbers he needs. The response from a `client.messages.create` call has a `usage` field that reports the input and output token counts, and those counts are what the bill is calculated on. In Python, with `client` as his API client and `prompt` holding the request text:

```python
response = client.messages.create(
    model="claude-sonnet-5",
    max_tokens=300,
    messages=[{"role": "user", "content": prompt}],
)
print(response.usage)
```

This prints the counts for one request to Claude Sonnet 5, straight from the API. Ben can repeat the call with `claude-haiku-4-5` or `claude-opus-5` in the `model` field to see the counts for Claude Haiku 4.5 and Claude Opus 5.